To see how a signed lease compares with the letter of intent or term sheet for it, a reviewer can use a commercial real estate connector from the Claude marketplace. The same connector, by its listing's description, produces abstracts of appraisals and tests the arithmetic behind their valuations. Both capabilities belong to CREparser Deal Review.